**Q: To save space, we're about to start trimming old turns from our Claude API conversations. We support several Claude models. Anything to read first?**

Read about preserved thinking's prefix checks, which apply to edits of earlier turns in a conversation. Compare your trimming plan against the list of edits that are checked, then see which of your models the checks apply to. What a failed check does is described model by model, so don't test on one model and assume that the others react the same way. The guidance covers two outcomes and how to handle both, and a multi-model application should be ready for each. Everything is at `https://platform.claude.com/docs/en/build-with-claude/preserved-thinking/prefix-checks.md`.